Sorting thousands of product photos takes a TypeScript cataloguing agent hundreds of tool calls. It runs on the Anthropic SDK tool runner, the helper that loops through Claude's tool calls. When the history grows large, the developer's code stops the runner, builds a summary by hand and starts a fresh runner.

On-demand compaction, a beta feature in which Claude summarizes a conversation when the application asks, is built into the runner:

```typescript
runner.compactBeforeNextTurn();
```

The current turn and its tool calls finish first. The runner then sends the compaction request and swaps its history for the message that comes back. It does not add the beta itself, so create it with `compact-2026-09-04`.

Java and PHP use the same method name. Python uses `compact_before_next_turn()`, Ruby uses `compact_before_next_turn`, and C# and Go use `CompactBeforeNextTurn()`.